# Worked Example: Deciding Whether a Longer RAG Answer Is Correct

A retrieval augmented generation (RAG) pipeline can write more than its reference answer contains. In the recorded end-to-end evaluation of the Claude Cookbook guide "Retrieval augmented generation" (July 2, 2024), Claude 3.5 Sonnet served as the judge. Its verdicts turned on two checks: whether critical information was missing, and whether anything contradicted the Correct Answer. Passing both earned a correct mark regardless of wording, added detail or omitted supplementary points.

## Case 1: deploying reliably

The Generated Answer and the Correct Answer both called for retry logic to handle errors, thorough staging and testing, load testing, error handling and logging, a gradual rollout, documentation and training, and monitoring and alerting.

- *Missing critical information?* None; all seven practices appeared.
- *Contradictions?* None; the generated text only added more specific implementation detail.
- *Verdict:* correct.

## Case 2: pretrained models compared with Claude

Both answers made three points. Pretrained large language models start from training on unlabeled text. Such base models are not inherently good at answering questions or following instructions. Claude received further training and fine-tuning, RLHF (reinforcement learning from human feedback) included, and is more capable at various tasks as a result.

- *Missing critical information?* None; the contrast between a basic pretrained model and Claude was intact.
- *Contradictions?* None; the added remarks on interpretability and adaptability were absent from the reference but did not conflict with it.
- *Verdict:* correct.

A critical omission produces the opposite result. On another question in the same run, an answer that gave only one of two main methods was marked `false`.